An online tutoring company keeps past Claude API requests in a database and wants a Go "replay" button. The handler must read the saved request's fields for display and then resend the request with nothing dropped.

With the Anthropic Go SDK this takes two calls, because unmarshaling alone can lose values from parameter structs without an error. `UnmarshalJSON` fills the struct's fields so that code can read them. `param.SetJSON`, available in SDK v1.20.0 or later, attaches the raw JSON. The steps are the same for JSON that comes from middleware or a previous request.

```go
import "github.com/anthropics/anthropic-sdk-go/v2/packages/param"

// b holds the stored JSON
var params anthropic.MessageNewParams
if err := params.UnmarshalJSON(b); err != nil {
	panic(err)
}
param.SetJSON(b, &params)

b2, _ := json.Marshal(params)
fmt.Println(string(b) == string(b2)) // true
```

After the second call, `params` marshals to the stored JSON and not to its fields.